A music-lesson planner sold to conservatories makes two sorts of Claude API calls. Teachers trigger lesson plans, and the vendor reruns some prompts to check output quality. The vendor thinks conservatories should fund the plans but not the checks.

Linked billing, in beta, handles the split through `bill_to`, a setting inside the request body's `billing_policy` field. For a lesson plan, the linked conservatory pays:

```json
"billing_policy": { "bill_to": "user_profile" }
```

For a quality check, the vendor pays:

```json
"billing_policy": { "bill_to": "self" }
```

The app's operator service account sends these requests, names the conservatory's user profile in the `anthropic-user-profile-id` header, and includes the beta header value `user-profiles-billing-2026-10-01`. Since the value is set per request, one customer's usage can be divided between both parties. The exception is a vendor whose organization Anthropic has limited to billing customers, which can't pay for requests itself.